A cron script for a community radio station is supposed to draft show blurbs with the `ant` CLI. The station's web app already passes a Google credentials object to its SDK client, and the volunteer writing the script searches for a flag that would accept the same thing.

When `ant` calls Claude Models on Google Cloud (Anthropic managed), the Claude API reached through a Google Cloud project, its token always comes from Application Default Credentials (ADC). It accepts no credentials object and no token provider, which is a function that returns access tokens. Those are SDK client options.

The script therefore needs an ADC source. With a service account key file:

```bash
export GOOGLE_APPLICATION_CREDENTIALS=/home/radio/sa-key.json
```

Also keep any API key, authentication token, configuration profile and Anthropic federation variables unset, since the CLI can use one of them instead of the Google Cloud settings.